**Q: I'm benchmarking effort levels on Claude Sonnet 5.6, and one run at `max` burned a lot of tokens and came back with no text at all. Bug?**

A: That is a known risk of the level. At `max`, Claude Sonnet 5.6 can reach the `max_tokens` limit and return no text. It can also spend many more tokens without giving a better result. The limit is spelled `maxTokens` in the Java and PHP SDKs and `MaxTokens` in C# and Go.

Claude Sonnet 5.6 has five effort levels, set through `output_config.effort`, and `max` is the one to try last. Reorder your benchmark to start at the default, `medium`, or at `low` if your code ran without thinking. Compare quality and cost on your own tasks at the other levels before testing `max`.